What matters for a given Claude request is whether it was sent before or after the workspace's new configuration took effect. A request from before that moment gets no coverage, and data already written isn't relocated: it stays in its original location until expiry. This timing rule belongs to Enterprise Frontier Safeguards (EFS), Anthropic's beta Zero Data Retention arrangement for eligible organizations.